Lena's agent at a design studio works with both an uploaded PDF and a code repository. She assumed that she would need two separate lookups, one for each kind, to build an inventory table for a session.

One call is enough. In the example response of List Session Resources (`GET /v1/sessions/{session_id}/resources`), a beta Managed Agents endpoint of the Claude API, a resource of type `file` and a resource of type `github_repository` sit in the same `data` array. Both entries share these fields:

- an `id` that begins with `sesrsc_`, such as `sesrsc_011CZkZBJq5dWxk9fVLNcPht`
- a `type`
- a `mount_path`
- `created_at` and `updated_at` timestamps, such as `2026-03-15T10:00:00Z`

Lena can use those shared fields as her table's columns and check `type` to tell the two kinds apart.